Watching her long migration script run, Sofia sees dozens of workers and can't tell discovery from conversion. She would like headings, a status line, and a way to name the target folder at launch instead of editing the file.

The body of a Claude Code dynamic workflow script, which orchestrates subagents, provides all three alongside `agent()`, `pipeline()` and `parallel()`:

- `phase()` puts the agents that come after it under a title in the progress view.
- `log()` displays a message above the phases.
- `args` is a global holding the input given to a saved workflow at invocation; it is `undefined` when none is passed.

Sofia adds a `phase()` call before discovery and another before conversion, reports status with `log()`, and reads the folder from `args`.

If she mistypes something while editing, Claude Code reports a syntax error in the body at the moment she runs the workflow.